**I figured Compliance API rate limits were per endpoint, so my chat export couldn't slow my activity ingestion. Now both get 429s. Why?**

They draw on the same budget. Anthropic's Compliance API allows 600 requests per minute for each parent organization, and that allowance is shared across every `/v1/compliance/*` endpoint, every key and every linked organization under that parent. Calls for chats use up the same 600 as calls to the Activity Feed, and issuing another key adds no capacity.

Session transcripts add a wrinkle. The remote session endpoints carry a second request budget on top of the shared limit. The local session endpoints have no such second budget. Plan the combined request rate of all your jobs against 600 per minute.